**`otlpResourceAttributes` and user identity in Claude Desktop on 3P telemetry**

`otlpResourceAttributes` can hold static values that override the user identity Claude Desktop on 3P sends to an OpenTelemetry collector. A static `enduser.id` placed there wins over the identity supplied by `endUserAttribution`, the key that reports the signed-in user, and it is sent even with that key off. The `process.owner` attribute, which carries the OS login name, is always sent. Setting a static `process.owner` in `otlpResourceAttributes` replaces it.